Hand a fresh session three on-call pages that a previous session has already worked through, and it repeats the entire investigation from nothing. This holds only until memory stores are added, because before then no session passes anything to another. Participants run this experiment themselves just ahead of the memory part of Ship Your First Managed Agent, Anthropic's Code with Claude workshop on Claude Managed Agents.